# Spot the mistake: four lines from a Claude model inventory

An operations team keeps an inventory of the Claude models it runs across clouds. Four entries contain an error.

**Entry 1: "Claude Haiku 4.5, Google Cloud (Google managed): `claude-haiku-4-5-20251001`."**
That spelling belongs to the Claude API. Claude Models on Google Cloud (Google managed) separates the date with `@`, so the entry should read `claude-haiku-4-5@20251001`.

**Entry 2: "Both Google Cloud offerings: always use the `@` format."**
The pattern `claude-{name}-{major}-{minor}@{YYYYMMDD}` applies only to the Google managed offering and only to models before the 4.6 generation. The Anthropic managed offering follows the Claude API format for those models. For 4.6 and later models, such as `claude-sonnet-4-6`, neither offering departs from the Claude API format.

**Entry 3: "Claude Haiku 4.5, both Amazon Bedrock endpoints: `anthropic.claude-haiku-4-5-20251001-v1:0`."**
This dated ID is for `bedrock-runtime`, and calling it there requires an inference profile prefix such as `global.` or `us.` in front. On `bedrock-mantle`, pre-4.6 models are listed by an ID with no date. Claude Platform on AWS and Microsoft Foundry do the same, and each platform's model table gives the ID to use.

**Entry 4: "Retirement column: fill in for dated IDs only."**
Having no date does not exempt an ID from retirement. Deprecation and retirement are scheduled separately for every Claude model ID, so `claude-sonnet-4-6` needs its own value in that column just as `claude-haiku-4-5-20251001` does.